The work queue statistics explain a session that won't leave the queue in a self-hosted Claude Managed Agents (beta) environment. Such a session has no worker claiming its work, and it waits instead of failing. `depth` counts items waiting to be claimed, and `workers_polling` counts workers that polled in the last 30 seconds. In Python, run outside the worker host with your organization API key:

```python
import os

import anthropic

client = anthropic.Anthropic()

stats = client.beta.environments.work.stats(os.environ["ANTHROPIC_ENVIRONMENT_ID"])
print(f"depth={stats.depth} workers_polling={stats.workers_polling}")
```